Scores for a concert-finder assistant on the Claude API have been sliding, although nobody touched its prompt. The assistant looks up ticket prices and show dates with a tool, and its expected answers were typed in when the test suite was first written.

The likely issue to check is staleness. When eval cases reference live facts, such as prices, dates, API responses or library versions, the question to ask is when the gold answers (the reference answers used for grading) were last verified. An answer that is correct today gets marked wrong against a stale key. If a show was moved to a new date, the assistant loses the case for reporting the new one.

The developer should establish a last-verified date for each live-fact gold answer and recheck old ones against current listings before blaming the model.